Every time Hana rewrites the instructions behind her recipe-summarising app, she pastes in the same three recipes, reads what comes back and decides by gut feeling whether things improved. Her co-founder keeps asking for a more dependable way to compare versions.

The topic she needs is prompt evaluation, and the Claude Academy course "Building with the Claude API" has a module with that name. "Prompt evaluation" opens with an introductory lesson of the same title and then presents "A typical eval workflow", where eval is short for evaluation. "Generating test datasets" speaks to her shortage of examples, and "Running the eval" follows it. Two lessons cover grading: "Model based grading" and "Code based grading".

It is the course's second module, placed after "Accessing Claude with the API", and it finishes with "Quiz on prompt evaluation".